Anthropic needs a record of which product a client ID belongs to and where in that product to send a customer's browser following approval. That address is the redirect URI, and it is subject to the redirect URI rules. The record that ties the two is the OAuth app for Linked billing, a beta Claude Platform feature. Developers make one with the **Create** button at platform.claude.com/customers/oauth-apps in the Claude Console.